Copying a channel's ID out of Slack gave a podcast network's developer `C05HJKL6MNP`, but the update call she wants to make expects an ID of another shape.

The Claude Tag API, a beta for Claude Enterprise organizations that changes how Claude behaves in Slack, identifies a channel by an ID that starts with `slch_`. To get it, she lists channels and filters by Slack's own IDs for the workspace and the channel. In the Python SDK, with an Enterprise Admin API key in `ANTHROPIC_API_KEY`:

```python
client = anthropic.Anthropic()

page = client.beta.organization.claude_tag.slack_channels.list(
    slack_workspace_id="T01ABCD2EFG",
    slack_channel_id="C05HJKL6MNP",
)

for channel in page.data:
    print(channel.id)
```

She stores the returned `slch_` ID and sends it in later updates. An empty list means that she should set up the channel to give it an ID, after first looking under the Grid's ID if the company uses a Slack Enterprise Grid.